An online course platform once told Claude to consult a launch checklist whenever it used the content team's tools in Slack. The launch is over. The developer wants the tools to stay and the guidance to disappear, and had been about to overwrite it with filler such as "none".

That guidance lives in the instructions of a Claude Tag Bundle, a named set of access attached to Slack channels or workspaces. The Claude Tag API (beta, Claude Enterprise only) clears instructions when the update request sends an empty string as `instructions`. With the Python SDK:

```python
client = anthropic.Anthropic()

bundle = client.beta.organization.claude_tag.bundles.update(
    "capp_011CZkZjLP1cWxj5EtMmdgbq",
    instructions="",
)
```

Every channel and workspace with the Bundle attached shares the same text, so the instructions are cleared for all of them. The key needs the `write:claude_tag` scope.